**Which endpoint updates or renames a file in Claude's Files API? Can't find one.**

There isn't one. Once a file is uploaded, neither its content nor its name can be changed. To replace a file, say a price list that gets revised each quarter, upload the new version as a new file and delete the old one.

The new upload receives its own `file_id`, so update whatever references your code stores before removing the previous version. Deleted files cannot be recovered. In the Python SDK, the deletion step looks like this, where `file_id` holds the old file's ID:

```python
client.files.delete(file_id)
```

Over HTTP, the same operation is `DELETE /v1/files/{file_id}`.